Enterprise Frontier Safeguards (EFS) on Claude Models on Google Cloud (Anthropic managed), currently in beta, needs a storage bucket that you own. Supplying your own encryption key is optional, and a workspace without one uses an Anthropic-managed key. You add the bucket and any key on the Data retention page of the Claude Console (platform.claude.com/data-controls/retention), after selecting **Organization** at the top of the page.